A former software engineer now studying for the bar wants to open the record of her practice sessions and see what each one stores.

After every session, the `bar-prep-questions` skill in the law-student plugin of Anthropic's claude-for-legal repository appends an entry to `study-plan.yaml` under `session_history`:

```yaml
session_history:
  - date: 2026-05-08
    subject: Evidence
    type: bar-prep-mbe
    n_questions: 10
    score: 6
    weak_subtopics: [hearsay-exceptions, character-evidence]
    jurisdiction_mode: mixed  # or ube / state-specific
```

The fields are `date`, `subject`, `type`, `n_questions`, `score`, `weak_subtopics` and `jurisdiction_mode`, which takes `mixed`, `ube` or `state-specific`. If she has no `study-plan.yaml`, Claude writes the history to `~/.claude/plugins/config/claude-for-legal/law-student/session-history.yaml` instead, so future sessions can still be weighted toward the subtopics she misses.